A startup's technical lead, Arjun, assumes that better ticket sorting means training a custom model, yet his team has only a small set of labeled examples. The Claude Cookbook guide "Classification with Claude" takes another route: retrieval-augmented generation (RAG), in which labeled examples similar to the incoming ticket are looked up and placed in Claude's prompt.

The guide gives three reasons why this suits classification. Similar past examples help Claude tell apart categories that are semantically close. Few-shot learning, meaning learning from a handful of examples in the prompt, improves accuracy without fine-tuning. Retrieval is also dynamic, so every query receives the examples most relevant to it. In the guide's Claude Haiku 5.5 setup, 68 training tickets are embedded with VoyageAI and the 5 closest ones accompany each new ticket. Arjun can try this with the labels he already has.